The Claude Code value tab in the Claude Enterprise admin console summarizes usage and cost data so that admins can understand the value of Claude Code at a glance. It estimates three things: productivity lift, cost per commit and annual value. According to Anthropic's July 2, 2026 announcement, every formula is visible in the tab and the inputs are adjustable.